Where a Claude Team or Enterprise organization restricts desktop extensions through the Desktop Extension Allowlist, giving researchers 10x analysis in Claude begins with an Organization Owner. On the "Desktop" tab of Admin settings > Connectors, the Owner checks that "Allowlist" is on, clicks "Browse", searches for "10x Genomics", selects that result, and clicks "Add to your team". Each member still needs to download the Claude Desktop App and personally install the 10x Genomics extension.